A spreadsheet showing Claude spending 100 times higher than expected has probably read cents as dollars. If the reported figure is `"780"`, the organization spent $7.80, not $780. All costs are in US dollars, delivered as decimal strings and expressed in cents, the lowest unit. That format is used by the Cost API at `/v1/organizations/cost_report`, which belongs to the legacy Usage and Cost API for Claude Console organizations.